**Reselling Claude features: does a customer's ZDR request need paperwork on our side?**

*One of our business customers asked whether we can give them zero data retention. I figured it was just a setting we flip.*

It's more than a setting. Some companies that build on Claude can offer zero data retention (ZDR) to their own customers, called end customers, but only on certain models. For promptable offerings, two things come first: your company must accept terms, and it must check which end customers are eligible. Your customer's request alone doesn't settle either point.

There is one case to look at before you start. When the people who use your product can't direct or prompt the model, first check whether you need the terms at all.